A fitness app sends Claude several tools with each chat message, and the developer plans to add sample calls to them. Watching prompt size, he wants an estimate of what the samples will add before writing them.

The Claude API field for sample calls is `input_examples`, set on a tool definition to show Claude how to call that tool. The examples add to prompt tokens. An example with a few flat values adds about 100 tokens, and one with nested objects adds about 200.

His `log_weight` tool takes a few flat values, so two examples come to about 200 tokens. His `save_workout` tool nests sets inside exercises, so three examples come to about 600. Together that is roughly 800 extra prompt tokens, a figure he can use to decide which tools get examples and how many.